Re-check instructions, such as "double-check your answer" or "re-verify before responding," ask a model to review its output again. They should be avoided in prompts for Claude Opus 5, which catches and fixes its own mistakes well without prompting. The instructions compound with what the model already does, adding cost without improving results. Explicit verification instructions have the same drawback on Claude Opus 5.